**Q: I run a small practice. What's the business case Anthropic makes for Claude for Financial Advisors?**

A: Anthropic's case rests on advisor time. Claude for Financial Advisors is a suite of connectors and workflow skills for research, prep and documentation tasks. Anthropic says that when Claude handles administrative work like meeting prep, follow-up drafts and pipeline review, advisors can spend more of their time serving clients. The company adds two possible effects at the practice level: firms can expand their customer base, and they can offer more services, such as tax, estate, insurance and retirement planning.